A developer planning to give Claude the Bash, computer use, memory or text editor tool on Amazon Bedrock can do so, because tool use is available there with all four. The same application can rely on citations, structured outputs, thinking, prompt caching and the Messages API. Each of these is a supported feature of the `bedrock-runtime` endpoint.